The nightly reporting bot at Luis's startup was shut down last month, and he wants to retire the machine identity it used. His Rust cleanup script tries a `delete` call on it, and no such method turns up.

Organization service accounts in the Anthropic Rust SDK are archived rather than deleted. The beta resource `client.beta().organization().service_accounts()` has `create`, `retrieve`, `update`, `list` and `archive`, with no `delete` among them. The method Luis needs is `archive(ServiceAccountArchiveParams)`. It sends a POST, not a DELETE, to `/v1/organizations/service_accounts/{service_account_id}/archive`, and awaiting it returns a `BetaServiceAccount`, the same type that `retrieve` returns.

```rust
// params: ServiceAccountArchiveParams
// returns BetaServiceAccount
client.beta().organization().service_accounts().archive(params).await
```

He swaps that call into the cleanup script in place of the missing one.